The product launch template in the email-sequence skill of Anthropic's Marketing plugin is 4-6 emails over 2-3 weeks: a teaser or pre-announcement, a launch announcement with full details, a feature spotlight or use case, social proof and early results, a limited-time offer or bonus, and a last chance or reminder. The same skill's event follow-up template is 3-4 emails over 7-10 days: a thank you with key takeaways or recordings, a resource roundup from the event, a related offer or next step, and a feedback survey.